`medium` is the default effort level of Claude Sonnet 5.6, released on December 21, 2026. On Claude Sonnet 5.5, the default was `high`. The default is the level a request gets when it leaves the effort setting unspecified. For an app that relied on the older model's `high` default, Anthropic's guidance was to test several levels on Claude Sonnet 5.6 and then set one explicitly.